A public library's catalog assistant runs on `claude-opus-5-6`. Its searches are quick, and the developer only wants each tool reply labeled as a success or an error in one consistent field. She wonders whether that label commits her to the machinery for slow background jobs.

It doesn't. On the Claude Messages API, the first `tool_result` of any tool that the application runs can carry `status: "completed"` or `status: "failed"`. Such a call has ended, so it doesn't need the wait tool (`wait_20261101`, which Claude calls to pause for pending results) in `tools`. Only `status: "running"` makes a call async.

```json
{ "type": "tool_result", "tool_use_id": "toolu_01", "status": "completed", "content": "3 copies available at the Elm Street branch." }
```

Some limits still apply. A block with `status` can't also have `is_error`, a `failed` result needs non-empty text, and batch processing allows no `status` field.